**Our team wants a final check of an Instagram post package before sign-off. I've heard the Automations.app plugin for Claude has a skill that includes human approval in that check. True?**

True. The Instagram Posts Skills - Automations.app plugin contains `instagram-feed-approval-handoff`, which validates the posting package for an Instagram static image or carousel. According to the plugin's marketplace listing, the validation includes the exact assets, captions, rights, accessibility, claim substantiation, account/format assumptions and human approval. Claim substantiation means that statements made in the post have support. The skill matches what the listing's overview calls "approval-ready publishing handoffs."